**Q: My web page got a 504 on a Zoom Scribe fast-mode upload, though the backend log shows 200 a bit later. That 504 means the transcription failed, doesn't it?**

Not automatically. According to the `scribe` skill in the partner-built Zoom plugin for Claude, a frontend `504` paired with a backend `200` should be treated as a browser/edge timeout race rather than an automatic transcription failure. Fast mode in Zoom AI Services Scribe is a synchronous call, and a hosted browser flow can time out before the upstream response returns.

The skill reports this pattern on some browser requests of about 59.2 MB in a deployed sample. For hosted UIs, it recommends an async request/polling wrapper around fast mode instead of holding the browser open.